An email-drafting plugin for sales teams gets errors whenever it calls `claude-3-5-sonnet-20240620` on the Claude API. The maintainer remembers a later version of the same model and tries `claude-3-5-sonnet-20241022` as a quick fix. The errors continue.

Both IDs are Claude Sonnet 3.5 models, and they shared one schedule. Anthropic deprecated the pair on August 13, 2025 and retired both on October 28, 2025. Moving from the older ID to the newer one only trades one retired model for another, and requests to either fail.

The recommended replacement is the same for both: `claude-sonnet-5-5`. The maintainer should replace each occurrence of the two Claude Sonnet 3.5 IDs with `claude-sonnet-5-5` and test the plugin's drafts on it before releasing the update.